`Default` is the C# type that selects the API's `"default"` form of server-side refusal fallback on a beta messages call in the Anthropic C# SDK:

```csharp
Fallbacks = new Default(),
Betas = ["server-side-fallback-2026-07-01"],
```

Its effect depends on the category of the decline. Where that category has a recommended fallback model, that model re-serves the request inside the same call. Where it has none, the refusal stands and `StopReason` is `"refusal"`. This beta is documented only for the Claude API and Claude Models on Google Cloud (Anthropic managed).